**Showing only pending, approved or denied spend limit increase requests**

An unfiltered call that lists spend limit increase requests on the Claude API returns approved, denied and pending requests together. To get a subset, for example just the pending ones, name the wanted values from `"approved"`, `"denied"` and `"pending"`, which make up the type `BetaSpendLimitIncreaseRequestStatus`. They are passed as an array in the optional `status[]` query parameter of the beta organization endpoint List Spend Limit Increase Requests (`GET /v1/organizations/spend_limit_increase_requests`).